# Two kinds of evidence that an MCP tunnel works (Claude Enterprise)

An MCP tunnel in Claude Enterprise can be judged on its connection or on a real request, and each judgment draws on a different log of the tunnel stack. The `tunnel-client` log records whether Anthropic accepted the install's connect token. The `mcp-proxy` log records TLS handshake failures and every completed request, along with the status that your MCP server returned. A handful of commands against these logs, run on each install, separates connection trouble from certificate trouble and from server trouble.

**Connection evidence.** Helm and Docker Compose installs use the same filter on the tunnel client's log:

```bash
grep -E "relay authenticated|at capacity"
```

A healthy result has `relay authenticated` lines that name your routes and no `at capacity` line. Helm adds pod readiness:

```bash
kubectl -n mcp-tunnel get pods -l app.kubernetes.io/component=gateway
```

Each pod should read `2/2` in the `READY` column, and being Ready takes at least one connection. A pod stuck below `2/2` is treated as a rollout that doesn't finish. An older `at capacity` line from a pod now at `2/2` can be left alone.

**Request evidence.** The log lines have limits. They don't prove that the connection is up now, and they don't prove that the domain and certificate are correct. Once the MCP server has a connector, a tool call supplies the missing evidence. A member of the organization finds the connector in their claude.ai connector settings, signs in with **Connect**, and asks Claude to use one of its tools. The outcome is then read from the `mcp-proxy` log.

Research preview tunnels in claude.ai support these checks only from release 3.0.0 onward.